A data engineer leaves a coding session after Claude Code finishes its turn, then sends a new message just as the company's machine is archiving that session's work. The platform team wonders whether a second machine could pick it up mid-archive.

In a Claude Code self-hosted environment (public beta on Team and Enterprise plans), the archiving runs in the `post-session` hook, and a released session can resume on another runner. On a runner on v2.1.236 or later, a session that is idle after a turn, or that timed out at startup, is handled in this order: the runner stops the child process, runs the hook to completion, and only then releases the session. A message sent while the hook runs can't resume the session on another runner before the hook finishes.

A session whose turn has ended and that holds only background tasks counts as idle.